**Q: I saw something called Type in the Claude marketplace. What is it?**

Type is a plugin listed in the Claude marketplace at claude.com/marketplace/plugins/type. Its tagline reads "Bring your team's context, tools, and work to Claude." The listing describes Type itself as "a shared workspace where teams build on each other's AI work." The plugin links Claude to that workspace, and the listing page carries an "Add to Claude" link. According to the listing, the connection covers a team's conversations, documents, skills, and business tools.